To see when a Claude Tag Bundle's secret was last sent, read `last_used_at`, keeping in mind that it can lag behind the actual last use and is null for a credential that was never sent. Beside it are `created_at`, `updated_at`, `read_only`, `bundle_id`, `display_name`, `allowed_hosts`, `path_prefixes`, an `apc_`-prefixed `id` and a secret-free `auth` (header names only for the bearer type). These fields make up the `"bundle_credential"` object that the Claude API's beta Create Bundle Credential endpoint returns.